Claude via AWS AI Factories serves Claude through Amazon Bedrock inside the AWS AI Factory, the dedicated deployment that AWS builds and operates in a customer's data center. Inference, the work of running the model on an input to produce an output, takes place entirely on AI infrastructure in that data center. As a result, inputs and outputs stay on premises. Anthropic announced the offering on Dec 2, 2026, for approved geographies.